**How exactly are "positions" counted for the prompt cache's lookback of 20 when tools are involved?**

A `cache_control` breakpoint searches back at most 20 positions for an earlier cache entry, and on the Claude API consecutive tool blocks are grouped. An unbroken run of `tool_use` blocks counts as one position, and an unbroken run of `tool_result` blocks counts as one position too.

Twenty-five parallel calls plus their twenty-five results therefore use two positions, which leaves the previous request's entry inside the window. A sequential loop is different: call, result, call, result breaks up the runs, so each step adds positions. A long loop like that, or many text and image blocks, can exceed 20 and cause a silent miss. An intermediate breakpoint every ~15 positions prevents it.